**Which streaming event holds the text to display**

When streaming is enabled, Claude sends six types of events, and most of them are signals about structure: a message has started, a content block has opened or closed, the message is complete. An application that wants to put Claude's words in front of a user has to pick out the events that contain the generated text, piece by piece. Those text-bearing events are the ContentBlockDelta events.